**Saving approved outreach for the owner to schedule**

Owners who want to schedule their outreach in Mailchimp can have an approved sequence stored there as campaign content, provided the Mailchimp connection exists. Saving is all that happens: the content stays unsent until the owner schedules it and clicks send within Mailchimp. Claude follows this arrangement under the outreach-composer skill of Anthropic's small-business plugin, which uses Mailchimp for holding drafts and not as a way to deliver email.